PreCompact is a Claude Code hook event that fires before Claude compacts the conversation context to free up space. Compaction summarizes older parts of the conversation, so some details get lost. Anthropic suggests using the hook to back up the full transcript, save important decisions or code snippets, or log session milestones. Its matcher can be `"auto"` or `"manual"`, which distinguishes automatic from user-triggered compaction.

```json
{
  "hooks": {
    "PreCompact": [
      {
        "matcher": "auto",
        "hooks": [
          {
            "type": "command",
            "command": "/path/to/backup-transcript.sh"
          }
        ]
      }
    ]
  }
}
```